Montgomery County Food Bank, a Texas nonprofit, used Claude across its organization, according to its Claude customer case study. The work ranged from sourcing and fleet scheduling to donor stewardship and strategic planning. Two models divided much of the load: Claude Opus 5.5 handled most daily tasks, while Claude Fable 5.1 took on the hardest strategy and data problems.